**Decision guide: classifying contacts and reading engagement in a Common Room account plan**

The `generate-account-plan` command, part of the partner-built Common Room plugin in Anthropic's anthropics/knowledge-work-plugins repository, gives Claude rules for handling a company's contacts and activity. The questions below follow those rules.

**Which contacts go on the stakeholder map?** Claude fetches the top 5 contacts at the company, sorted by member score from highest to lowest. Each one receives a label from a list of five: Champion, Economic Buyer, Influencer, End User or Unknown.

**Is Spark persona data available?** Spark is one of the research sources that the plugin draws on. If its persona data exists, Claude uses it to choose the label.

**Is Spark unavailable?** In that case Claude infers the role from the contact's engagement patterns and how recently the contact was active.

**Is activity data missing too?** With neither Spark data nor activity data, the label is Unknown.

**What does the organization's activity show?** Claude pulls all organization activity for the last 90 days, up to 50 activities. From that it identifies whether engagement is growing, stable or declining, who the most active contacts are, and which channels they engage through.

**Did Common Room return only sparse data for the account?** Then Claude writes an abbreviated plan that covers only the sections with real data. The Stakeholder Map and Engagement Analysis sections are left out entirely if no data supports them, and the same holds for Opportunities and Risks. The command's stated reason is that "a short honest plan with gaps clearly noted is far more useful than a comprehensive-looking plan built on fabricated details."